Two agents are on the roadmap at an online furniture shop. One answers stock questions by calling an inventory lookup. The other issues refunds, and a support lead wants to click "approve" before each one goes out. The developer wonders whether to write the request-and-execute cycle by hand for both.

For a custom-tool agent on the Claude Messages API, the default is the SDK tool runner (beta; Python, TypeScript, Java, Go, Ruby, PHP and C#), which is recommended over a manual loop. It calls the API, runs the tools and returns results until Claude is done, which suits the stock agent. The manual agentic loop, where the developer's code runs each step, is the better choice when an agent needs human-in-the-loop approval, custom logging or conditional execution. The refund agent needs a person's approval, so it gets the manual loop.